**The four self-hosted-only features of Claude Managed Agents**

Choice of inference provider, single sign-on, secret manager and agent tokens are the optional features that a self-hosted Claude Managed Agents server offers and the hosted service doesn't. The first sends model calls to the Claude API, a cloud provider or your own model gateway. The second accepts tokens from an OpenID Connect identity provider and assigns roles by group. The third stores the secrets of new vault credentials outside the database. The fourth adds a short-lived, signed token to an agent's MCP calls so that the receiver can verify the caller.